**Ticket breakdown: retiring Claude Sonnet 4 from a coding assistant**

Epic: move our Messages API integration from Claude Sonnet 4 to Claude Sonnet 5.6 (`claude-sonnet-5-6`). The tickets below cover steps that depend on starting from Sonnet 4. Steps shared by all starting models are tracked separately.

**Ticket 1: request settings that now fail.** Claude Sonnet 5.6 returns errors for four things our requests can contain.

- Thinking budgets: set an effort level with `output_config.effort` instead.
- Sampling parameters such as `temperature`: delete them.
- Assistant prefills, where we write the start of the reply ourselves: replace them.
- Forced tool use, where the request requires a tool call: switch to `auto` together with strict tools.

**Ticket 2: Sonnet 4 specifics.** Bring the text editor and code execution tools up to date, and add handling for the context window stop reason. Only teams leaving Sonnet 4 have these two items.

**Ticket 3: parsing and headers.** Review how we parse tool input. Drop beta headers that Sonnet 5.6 doesn't need: `context-1m-2025-08-07`, `interleaved-thinking-2025-05-14`, `output-128k-2025-02-19` and `token-efficient-tools-2025-02-19`. Swap `fine-grained-tool-streaming-2025-05-14` for `eager_input_streaming: true` on each user-defined tool that needs it.

**Ticket 4: tokens and capacity.** The price per token is lower than on Sonnet 4, but identical text yields about 30 percent more tokens. Raise the budget for both text and image tokens, and update any code that rescales image coordinates. If we hold a Priority Tier commitment, plan capacity without that tier. Calls made through Claude Models on Google Cloud (Google managed) need their regional endpoints replaced.

**Not needed.** Replacing the `output_format` parameter applies to migrations from Claude Sonnet 4.5 and Claude Haiku 4.5, so it has no ticket here.